**`group_by=["actor"]` with `order_by="requests"` (Python SDK)**

In Claude Platform's beta Usage and Cost Analytics API, `actor` is the identity a request is attributed to, such as a user, a service account, or an API key. Grouping usage by `actor` and ordering by `requests` lists the busiest identities first. This Python call covers September 2026. The SDK fetches further pages during iteration, so `limit=25` sets only the page size.

```python
import anthropic

client = anthropic.Anthropic()

rows = client.beta.organization.analytics.usage.list(
    starting_at="2026-09-01T00:00:00Z",
    ending_at="2026-10-01T00:00:00Z",
    group_by=["actor"],
    order_by="requests",
    limit=25,
)

for row in rows:
    print(f"{row.group.actor}: {row.usage.requests}")
```